# Acceptance checks before launching a research agent on a self-hosted server

An agent that reads the web, calls MCP servers and delegates work depends on how a self-hosted Claude Managed Agents server is configured. Confirm each item before release.

**Check 1: agent definition.** Some fields of an agent depend on the server's inference provider, so compare your definition with what that provider supports.

**Check 2: web access.** Confirm that web tools are turned on, which has to happen before agents can search or fetch. Then confirm that the specific tool exists, since the set varies by inference provider.

**Check 3: MCP hosts.** Every MCP server's host must be on the allowlist for MCP servers. With OAuth credentials, the token endpoint's host must be added as well.

**Check 4: Git.** The server's settings must allow the Git host. An agent copied from the hosted Accessing GitHub guide also needs `api.githubcopilot.com` on the MCP allowlist.

**Check 5: delegation.** Find out whether the server's settings limit dynamic workflows in multiagent orchestration or turn them off.

**Check 6: the client loop.** A session can pause for a tool call, which it reports as `session.status_idle` with a `stop_reason.type` of `requires_action`. Code based on the first example in the hosted Session event stream guide closes the stream at any pause. In the Python SDK, with `stream` opened by `client.beta.sessions.events.stream(session_id)`, the exit conditions should read:

```python
for event in stream:
    match event.type:
        case "session.status_idle":
            if event.stop_reason.type != "requires_action":
                break
        case "session.status_terminated":
            break
```

With this logic the client keeps reading through a pause and stops when the turn ends or the session terminates.